**Should every agent use programmatic tool calling now?**

*A teammate wants it as the default across our Claude API projects, even the bot that does one weather lookup.*

The feature is recommended for two cases. One is a task that chains many tool calls, because standard tool use spends a round trip on each and the latency and tokens add up. The other is a task whose intermediate results are large and should be filtered before they reach the context window.

In both, it helps that Claude composes the calls into a script that runs in the code execution container and passes only the final output back to Claude. A single lookup with a small result matches neither case. A report built from many chained queries, or from bulky exports, matches at least one.